Longer replies that are no better, work that spreads beyond the request, and a right answer abandoned after further rounds of checking all point to the same cause in Claude Chat and Cowork. They suggest that the effort setting, which governs how thoroughly Claude works before replying, is higher than the task calls for. Lowering it and looking at the next response shows whether that was the problem.